**Checking where a connector submission stands**

An author who has submitted a remote MCP server or MCP App to Claude's Connectors Directory will usually want to know two things: how far the submission has progressed, and whether a reviewer has commented on it. Both appear in one place, the developer portal at claude.ai/directory/manage. After approval, the connector's page in that portal is also where **Publish** is selected to list it. Escalations go by email to `mcp-review@anthropic.com`.